The `github_repository` resource in Claude Managed Agents has a defined shape and is the centre of the product's GitHub support. It is not limited to a single repository, because multi-repo mounting is supported: more than one repository can be mounted. Token rotation is supported as well, and it is covered with the resource shape and mounting under the GitHub topic.